Document, page and line item are the three reference points attached to each number in one Claude marketplace plugin's answers on public company financials. The claim comes from the plugin's own listing, which describes the output as "verified figures with every number traced back to its source document, page, and line item." That listing belongs to Kepler, which connects a user's Kepler account to Claude.